Practice rebuttals from a debate-coaching site began stopping mid-sentence after its upgrade to Claude Opus 5.6. The on-call developer remembers curing a quality dip on Claude Sonnet 4.6 by pasting the old reasoning number back in, and reaches for the same patch.

That patch would break the requests. Restoring `budget_tokens` means setting `thinking.type` to `"enabled"` (extended thinking), and Claude 4.7 and later models, Claude Opus 5.6 included, reject that value with a 400 error. The rollback worked before because Claude Sonnet 4.6 and Claude Opus 4.6 still accept extended thinking, though it is deprecated there.

On Claude Opus 5.6 the fix has to come from other Claude API settings, with `thinking.type` left at `"adaptive"`. If responses end with a `stop_reason` of `max_tokens`, raise `max_tokens` or lower `output_config.effort`. For answer quality, compare effort levels on the site's own evaluations.